An orchestra's program-note writer runs on the organization's internally patched build of Jackson, the Java JSON library. Calls to Claude stop with an exception saying the library's version is incompatible. The developer knows the patched build comes from a recent release and is certain it should work.

The exception comes from a runtime check in the Anthropic Java SDK, which is compatible with Jackson 2.13.4 or higher and throws when it detects an incompatible version. For this case, where the SDK threw but the developer is certain of compatibility, the check can be disabled using `checkJacksonVersionCompatibility` on `AnthropicOkHttpClient`, or on `AnthropicOkHttpClientAsync` for the asynchronous client.

Disabling it carries a risk: there is no guarantee that the SDK works correctly once the Jackson version check is off. A developer who is merely guessing should move to a compatible Jackson version and leave the check on.